During a ticket sale, Omar's event booking chatbot starts failing. He has been matching error message text with regular expressions to work out whether the app is sending too much traffic or something broke on Anthropic's side.

The OpenTelemetry span for a failed Claude API request has a string attribute, `error.type`, that holds the request's error type, for example `rate_limit_error`. Omar can group failed request spans by this attribute and drop the text matching.

The values differ slightly by who emits the span. API spans, emitted by the Claude API, use `api_error` when a failure in the API ends the request or its stream without an error response. SDK spans, emitted by the Anthropic SDK, can also hold other values defined for SDK spans for requests. If most of Omar's failed spans show `rate_limit_error`, rate limiting is behind the failures.